Developers who want a resilient bot that enters Zoom meetings as a visible participant, built on the Zoom Meeting SDK for Linux, can find instructions in the anthropics/knowledge-work-plugins repository on GitHub. That repository holds a partner-built Claude plugin for planning, building and debugging Zoom integrations, called the Zoom plugin. Its `meeting-sdk` skill contains the relevant document, titled Meeting SDK Bot (Linux).